Community radio hosts are happy for an agent to rearrange the overnight playlist, provided the station manager sees each change before it goes to air. The playlist function lives in the station's Python code.

In Anthropic's Managed Agents that function is a custom tool, and a call awaiting a decision arrives as an `agent.custom_tool_use` event with `evaluated_permission` equal to `"ask"`. The client gets the answer, sends the confirmation either way, and runs the tool only on a yes. The developer writes both `approved_by_user` and `call_tool`.

```python
approved = approved_by_user(event.name, event.input)
client.beta.sessions.events.send(
    session.id,
    events=[{"type": "user.tool_confirmation", "tool_use_id": event.id,
             "result": "allow" if approved else "deny"}],
)
if approved:
    client.beta.sessions.events.send(
        session.id,
        events=[{"type": "user.custom_tool_result",
                 "custom_tool_use_id": event.id,
                 "content": [{"type": "text",
                              "text": call_tool(event.name, event.input)}]}],
    )
```

One limit applies: if an interrupt closes the call while the manager is deciding, this simple pattern still runs the tool.